**The `getTemperature` tool in TypeScript**

`getTemperature` shows the TypeScript pattern for a custom tool in the Claude Agent SDK. It imports `tool` and `createSdkMcpServer` from `"@anthropic-ai/claude-agent-sdk"` and `z` from `"zod"`. The `tool()` call takes a name, a description, a Zod schema and an async handler that returns a `content` array, and `createSdkMcpServer` wraps the tool in an in-process MCP server.

```typescript
import { tool, createSdkMcpServer } from "@anthropic-ai/claude-agent-sdk";
import { z } from "zod";

const getTemperature = tool(
  "get_temperature",
  "Get the current temperature at a location",
  {
    latitude: z.number().describe("Latitude coordinate"),
    longitude: z.number().describe("Longitude coordinate")
  },
  async (args) => {
    const response = await fetch(
      `https://api.open-meteo.com/v1/forecast?latitude=${args.latitude}&longitude=${args.longitude}&current=temperature_2m&temperature_unit=fahrenheit`
    );
    const data: any = await response.json();
    return {
      content: [{ type: "text", text: `Temperature: ${data.current.temperature_2m}°F` }]
    };
  }
);

const weatherServer = createSdkMcpServer({
  name: "weather",
  version: "1.0.0",
  tools: [getTemperature]
});
```